A morning radio producer wants Claude to work from Taiwanese news articles, and he is scanning a list of tool names to see which ones concern written news.

In the CNA TAIWAN NEWS connector (中央社新聞), which lets Claude query the proprietary database of Taiwan's CNA directly, four tools share the prefix `cna-news-`:

```
cna-news-latest-category
cna-news-latest-newslist
cna-news-qsearch
cna-news-single
```

Two of the four carry "latest" in their names, `cna-news-latest-category` and `cna-news-latest-newslist`, and the other two are `cna-news-qsearch` and `cna-news-single`. The Claude marketplace listing gives these names without individual descriptions. It does say that the connector's answers can be traced back to the original news articles and that its data includes more than four million news releases. An active account is required.